Dev, who leads quality work for a pharmacy's shopping app and website, has a long backlog of bugs and only two developers this sprint. He needs to know which errors matter most and where on the site they cluster.

Contentsquare's plugin for Claude, found in the Claude marketplace, has three tools named for top errors, each with a different ordering in its name: `getTopErrorsBySessionsWithErrors`, `getTopErrorsByImpactOnGoal` and `getTopErrorsByMissedOpportunity`. Two further tools turn from errors to locations. `getTopPagesBySessionsWithErrors` is named for pages, and `getTopPageGroupsByLostConversions` is named for page groups and lost conversions. These five sit among the plugin's 21 tools. Contentsquare is an experience analytics platform for digital businesses, and its listing says Dev can put his questions to Claude in natural language.